**Questions and answers about the Everlaw plugin for Claude**

*What is the Everlaw plugin for?*
It is an integration listed in the Claude marketplace on claude.com. Its stated purpose is to let people search and explore their Everlaw database while working in Claude.

*Which tools come with it?*
Three are named on the Everlaw listing. In the order shown, they are `GetProjectSearchResult`, `PostProjectSearch` and `GetProjectBinders`. The listing shows only their names.

*Does the listing say anything about work on active cases?*
Yes. It addresses "live matters" and claims two benefits for users handling them: they stay in control, and they move faster.

*What does it say about confidentiality?*
The Everlaw listing claims that those benefits come without putting confidentiality or defensibility at risk. Its exact sentence reads: "Stay in control and move faster on live matters without risking confidentiality or defensibility." This is an assertion made by the listing, and the listing does not go on to define either term or explain how the integration protects them.

*How does someone start using it?*
The Everlaw page at https://claude.com/marketplace/plugins/everlaw carries an "Add to Claude" link, which opens in a new tab.